**Q: Our Claude for M365 third-party manifest has a URL that's unique to our company, with a long string of parameters on the end. That gives it separate storage, right?**

No, it uses the same store as every other Claude for M365 install on the device. A third-party manifest is built for one organization and carries that organization's configuration in a query string, which explains why no two such manifests are alike. Browser storage, however, is keyed only to the page's address: scheme, host, and port. A query string is not part of that address. Since your manifest still loads the add-in from `https://pivot.claude.ai`, it lands in the same storage as a store listing, an enterprise sideload, or another organization's third-party manifest.